**How to manage an organization plugin and its versions with the Anthropic TypeScript SDK**

The Anthropic TypeScript SDK handles an organization's plugins through `client.organization.plugins` and each plugin's versions through the nested `versions` resource. In these steps, `client` is the SDK client and `{ ...params }` is each request's parameter object.

1. Create the plugin with `client.organization.plugins.create({ ...params })`. It posts to /v1/organizations/plugins and returns a `Plugin`.
2. Add a version with `client.organization.plugins.versions.create(pluginID, { ...params })`. The request is POST /v1/organizations/plugins/{plugin_id}/versions, and the result is a `PluginVersion`.
3. See which versions exist with `client.organization.plugins.versions.list(pluginID, { ...params })`, a GET on the same path that yields a `PluginVersionsPageCursor`.
4. Inspect or fetch one version. Here the first argument changes from the plugin ID to the version.

```ts
// GET /v1/organizations/plugins/{plugin_id}/versions/{version} -> PluginVersion
await client.organization.plugins.versions.retrieve(version, { ...params });

// GET /v1/organizations/plugins/{plugin_id}/versions/{version}/content -> Response
await client.organization.plugins.versions.download(version, { ...params });
```

5. Read or change the plugin itself. `retrieve(pluginID, { ...params })` is GET /v1/organizations/plugins/{plugin_id}, and `update(pluginID, { ...params })` is POST to that path. Both give back a `Plugin`, as `create` does.
6. Review all plugins with `client.organization.plugins.list({ ...params })`, which returns a `PluginsPageCursor` from GET /v1/organizations/plugins.
7. Delete a plugin with `client.organization.plugins.delete(pluginID)`. This call takes only the ID, sends DELETE /v1/organizations/plugins/{plugin_id}, and returns a `DeletedPlugin`.